Taking inventory of secrets for a Claude Platform MCP tunnel (research preview) starts with how it was deployed. A Compose deployment set up manually holds its token in the shell environment, one set up programmatically holds it in `data/tunnel-token`, and either way `data/` contains the certificates and private keys. A Helm deployment stores credentials as Kubernetes Secrets. The keys and tokens found should be handled like the organization's other secrets, a practice called protecting credentials at rest.